**Reviewing a PR: a colleague added `type` to every entry in our Managed Agents toolset `configs`, saying it's mandatory. Is it?**

It isn't mandatory on requests. Claude Managed Agents (beta) infers `type` from the entry's `name`, so you can omit it. A request whose entries set only `name`, `enabled` and `permission_policy` is valid either way, which makes both entries below fine:

```json
{
  "type": "agent_toolset_20260401",
  "configs": [
    { "name": "web_fetch", "enabled": false },
    { "type": "web_search", "name": "web_search", "enabled": false }
  ]
}
```

When sent, `type` takes the same value as `name`. Responses always include it, whichever way the request was written. In the C# and Go SDKs, the fields are `Type` and `Name`.